The team behind a spreadsheet-formula assistant has stayed on Claude Opus 5 because they expect newer versions to carry higher rates. Claude API pricing goes the other way: Claude Opus 5.6 and Claude Opus 5.5 are cheaper per token than Claude Opus 5.

Both newer models cost $4 / MTok for base input and $20 / MTok for output, where MTok is a million tokens and prices are in USD. Claude Opus 5 charges $5 and $25. For the prompt cache, which stores a prompt prefix, Opus 5.6 and Opus 5.5 charge $5 / MTok for 5-minute cache writes, $8 / MTok for 1-hour cache writes and $0.20 / MTok for cache hits. The matching Opus 5 rates are $6.25, $10 and $0.50. All five rates are lower on Opus 5.6 and Opus 5.5.